**Two possible results of a successful MCP resource read**

A client that calls `resources/read` on a Model Context Protocol (MCP) server should not assume that every successful reply holds the same kind of result. In the 2026-07-28 schema, the `result` field is a union: it may be a `ReadResourceResult` or it may be an `InputRequiredResult`. In both cases the surrounding JSON-RPC message has `jsonrpc` set to `"2.0"` and includes an `id`. The schema names this success message `ReadResourceResultResponse`.